The database behind a garden-irrigation planner has one text column called `model`. It worked while every agent needed only a model name. Now the product owner asks which other model settings an agent can carry, so that the schema has to change only once.

On agent create in Claude Managed Agents (beta), `model` takes either a string or a config object. The string shorthand, such as `model="claude-opus-5-6"`, uses `standard` speed. The object holds the model `id` plus three settings:

- `speed`, for example `"fast"`, which only certain models and platforms accept
- `effort`, a level such as `"high"`
- `inference_geo`, either `"us"` or `"global"`, which pins the geography serving model requests

```python
# Python, passed to client.beta.agents.create
model="claude-opus-5-6"
model={"id": "claude-opus-5-6", "effort": "high"}
model={"id": "claude-opus-5-5", "speed": "fast"}
model={"id": "claude-opus-5-6", "inference_geo": "us"}
```

Four columns, one each for `id`, `speed`, `effort` and `inference_geo`, cover the object.